Before every question to Claude, Yusuf runs his paper search by hand and pastes the results in. As the developer of a study assistant, he wants the agent itself to call the search when a question calls for it.

LangChain's `@tool` decorator turns a Python function into a tool that an agent can use. The Claude Cookbook tutorial "Claude RAG agents with LangChain v1" (March 14, 2024, `langchain==0.1.11`) wraps retrieval this way, with a docstring stating when to use it:

```python
from langchain.agents import tool

@tool
def arxiv_search(query: str) -> str:
    """Use this tool when answering questions about AI, machine learning, data
    science, or other technical questions that may be answered using arXiv
    papers.
    """
    xq = embed.embed_query(query)
    out = index.query(vector=xq, top_k=5, include_metadata=True)
    return "\n\n".join([x["metadata"]["text"] for x in out["matches"]])

tools = [arxiv_search]
```

`embed` is a Voyage AI `VoyageEmbeddings` object and `index` a Pinecone index. The `tools` list is one of the three things the tutorial's Claude XML agent needs, along with a prompt and an LLM.